**Running model requests in a specific region with Claude Managed Agents**

When compliance dictates the region where model requests are processed, a Claude Managed Agents app needs a way to fix that location before it serves real users. Managed Agents meets this residency need by letting you pin the geography of inference. The capability is called inference geography pinning, and its identifier is `inference_geo`.